The Agent SDK monthly credit rollout asked nothing immediate of Claude Team and Enterprise admins. Eligible users on a team were to receive an email before June 15, 2026, containing details and instructions for claiming the credit. Because this allowance for Claude Agent SDK usage is per-user, each eligible member was expected to claim their own.